To confirm the signature and provenance of a Claude Enterprise MCP tunnel release, run two checks on each of three artifacts: the chart, the `tunnel-gateway` proxy image and the `tunnel-client` image. This loop exits at the first failure, and its digest placeholders take values from the MCP tunnel releases page.

```bash
(
  set -- \
    --certificate-identity-regexp '^https://github\.com/anthropics/(mcp-gateway|tunnel)/\.github/workflows/publish\.yml@refs/heads/main$' \
    --certificate-oidc-issuer https://token.actions.githubusercontent.com
  for REF in \
    us-docker.pkg.dev/anthropic-public-registry/charts/tunnel@<chart-digest> \
    us-docker.pkg.dev/anthropic-public-registry/images/tunnel-gateway@<gateway-digest> \
    us-docker.pkg.dev/anthropic-public-registry/images/tunnel-client@<client-digest>
  do
    cosign verify "$@" "$REF" > /dev/null &&
      cosign verify-attestation --type slsaprovenance1 "$@" "$REF" > /dev/null &&
      echo "Verified $REF" || exit 1
  done
)
```

The tool required is cosign, at version 3 or later.